`oldest_queued_at` covers two kinds of item in a self-hosted Claude Managed Agents queue (beta): those waiting to be claimed and those claimed but not yet acknowledged. It gives the timestamp of the oldest among them. C# and Go call it `OldestQueuedAt`, and Java and PHP call it `oldestQueuedAt`. With no qualifying item, JSON has `null`, Python and Rust have `None`, Ruby has `nil`, Java has `Optional.empty()`, and Go has `""`.